A mouse action from the Claude Messages API's `computer` toolset, such as `right_click` or `left_mouse_up`, can be invoked by the model directly or by a server tool acting on its behalf. Telling those two origins apart is the job of one field in the tool use block, the object that describes the call. That field is `caller`, typed as `ToolUseCaller`, and it is listed between `id` and `input`:

```
id: string
caller: ToolUseCaller
input: ComputerRightClickInput
```